**Why scrap is reported in dollars**

"47 parts scrapped" does not land in a production meeting, while "$8,400 of scrap, 71% of it on one part number" does, and it is the same data multiplied by a cost. That is the argument for pricing scrap at standard cost and downtime at the plant's cost-per-hour. Two cautions come with it. The scrap figure is an estimate representing exposure rather than a booked loss and must say so, and a missing rate makes downtime cost unknown rather than zero. These rules are part of the Claude for Manufacturing skill `daily-production-report`.